**Q: Travel-booking agent on the Claude API. It asks for the user profile, pages through results, then does date arithmetic, each as a separate model call. How do I cut the call count?**

Four levers fit a loop slowed by many model calls:

1. **Prefetch** what the application already knows, like that profile. The prefetch can delay the first visible output.
2. **Return more per call**, for example larger result pages. Bigger pages add input tokens.
3. **Move steps to code.** Date arithmetic is a candidate.
4. **Use programmatic tool calling.**

Since these change what the model sees or does across a task, test them on your whole eval. Try each alone against the current setup, then combine the ones that helped, because the effects don't simply add.